**Concurrent delegation, Claude Fable 5.1 coding agent. What do I build?**

Three pieces in your harness, the code that drives the agent loop:

1. A tool for starting a subagent that returns at once, without holding on until the subagent is done.
2. A delivery step that puts each subagent's result into a later `user` message to the lead agent when that result is ready.
3. A second, separate tool that the lead can call when it wants to wait for a result.

With these in place, the lead (the agent that delegates) can continue its own work during delegation. On coding tasks this lowers average time to completion at similar quality, token usage, and cost, although Claude Fable 5.1 still often waits.